**The check says "Code review timed out". What's the fastest way to rerun it?**

Post a new top-level comment on the pull request with this command:

```
@claude review
```

That runs Claude Code's Code Review again when the **Claude Code Review** check run is titled **Code review failed** or **Code review timed out**. Put the command at the start of a fresh top-level comment, not in an inline comment, a review body, or an edit. You need write, maintain, or admin permission on the repository, and for a pull request from a fork, permission on the base repository is what counts.

One exception applies: if the check run's summary says the session was interrupted and a new review of this commit was queued automatically, wait for that review.